Should a reconnecting client answer every call that lacks a result? The developer of a PHP ticket-resale site assumed so, and spent an afternoon preparing seat lookups for subagents that were no longer working.

In Claude Managed Agents sessions with async tools (beta, header `managed-agents-2026-04-01`), two thread states remove calls from the pending list. A `terminated` thread accepts no further input, so its calls are dropped. An idle thread's calls are dropped as well when its latest `session.thread_status_idle` event has `retries_exhausted`, since the server closes those calls the next time the thread runs. To tell which thread an idle event describes, the PHP code reads `sessionThreadID`. The field is `session_thread_id` in general, `sessionThreadId` in Java, and `SessionThreadID` in C# and Go.